**Q: In other systems I've used, archiving eventually purges the contents. Same for a Claude Platform workspace linked to an EFS customer's user profile?**

No, archiving here doesn't erase data. An archived workspace's files and message batch results aren't deleted, and once it's archived you can neither download nor delete them. Archiving also can't be undone, so there's no way back in to clean up.

If you're deleting an Enterprise Frontier Safeguards (EFS) customer's user profile, deal with the data while the linked workspace is still active. Download the files and results you need, delete those you must erase, and archive only after that. This cleanup is step two of the deletion procedure, following the step where you stop requests and wait for open Safety Cases to close.